A program director at a health charity has watched field teams drop new tools as soon as a trial period ends. Before funding another trial, she wants an example of a team that asked to keep one.

The International Rescue Committee (IRC) offers one. In its Burkina Faso pilot, the IRC used Claude to build offline HTML dashboards, light files into which a facility manager drags a local Excel file with no connectivity needed. Kristy Crabtree, the IRC's Global Lead of Technology for Programs, told Anthropic in a customer Q&A that the Burkina Faso team wanted to continue using the dashboards and "might protest if we refused." Her reason was that the team was already taking action based on the visualizations, for example by speaking with frontline workers about what the charts showed.